**Q: For the quickest commerce agent, I should just pick the model with the fastest token output, correct?**

Often that's mistaken. Anthropic's commerce agents guide (September 2, 2026) argues that smarter models can finish a task in fewer turns because they plan and issue tool calls more efficiently, and that this saving often outweighs their slower tokens.

The guide offers a rule of thumb: if your queries skew complex, or production shows more than about five turns per task, the smarter model is frequently the one that finishes faster. Which model that is depends on your traffic, so the guide says to choose by a sweep, meaning a comparison of models and configurations across your eval suite.